A bad edit left in `config/` endangers the Compose project that is still serving a Claude Enterprise MCP tunnel, because on a restart it reads the very files that the second project was started from. So when a no-gap change on Docker Compose goes wrong, for example the new proxy never logs `mcp-proxy listening`, the new tunnel client logs `at capacity`, or a test tool call fails, revert or repair the edit without delay. The second project, named by the shell variable `NEW`, must also be removed before the next attempt, with this command:

```bash
docker compose -p "${NEW:?}" down
```